Custom visuals, the inline diagrams and charts Claude generates in a conversation, can be personalized. A user states a preference in plain language, such as "make all my visualizations pink," and Claude will remember it. The feature is in beta and is available to all Claude users on web and desktop, in both chat and Cowork.